**Specification: a thinking-block validator for outgoing Claude API requests**

*Purpose.* Before each request to a model with preserved thinking, such as Claude Sonnet 5.6 or Claude Fable 5.2, the validator compares the outgoing assistant turns with the responses as received. It catches edits that would invalidate thinking and fail the API's prefix check, which can return a 400 error. Turns holding a `fallback` block follow a separate rule and are out of scope.

**R1. Omissions form an allowed pattern.** Missing thinking blocks must be the oldest ones, the newest ones, or all of them. A hole in the middle is rejected, since each block records its predecessor and the blocks after a hole are invalid.

**R2. Omissions are permanent.** A block that was left out of one request must be absent from every later one.

**R3. Neighbors travel together.** Where a turn has consecutive thinking blocks with nothing else between them, either all are present or all are absent, because the API checks them jointly.

**R4. Open rounds keep their reasoning.** While a tool call is open, that turn's thinking is sent back even if other thinking is being omitted, so that Claude finishes the round with it.

*Diagnostics.* On a mismatch, the report names the likely culprit:

| Symptom | Suspect |
|---|---|
| Unknown block types missing, or blocks reordered, merged or split | Serializer |
| Blocks with `"thinking": ""` missing | Filter that skips empty-looking blocks |
| A streamed thinking block that got no text is missing | Custom stream parser; the SDK's stream helpers retain it |

*Warning level.* A filter that removes every empty-looking block costs Claude that reasoning, since the `signature` carries it in encrypted form. One that removes only some creates the hole that R1 forbids.